Fatima handles software budgets at a design agency. She typed a new cap for her organization's use of Claude in Slack, clicked over to another part of the page, and later found the old number still in force. She was used to the box saving as soon as she left it.

The page is the spend limits page for Claude Tag, in admin settings. The Claude Code 2.1.292 release (October 6, 2026) changed two boxes there, the organization-wide spend limit and the default spend limit. They began saving only when the admin presses Save or Enter, and no longer when the admin clicks away. To change either limit, Fatima types the amount and then presses Save or Enter before she moves on. A number typed and left by clicking elsewhere is not saved.